**What happens when an MCP server loses its webhook subscriptions**

Losing stored webhook subscriptions is recoverable on a server that grants short TTLs. Each client's next refresh recreates its subscription, and for event types with a durable upstream, the client's persisted cursor, its saved resume position, fills in the interval. A server handing out subscriptions that never expire is in a different position and would have to store them durably. This is why MCP SEP-3415, the Events extension created 2026-10-05, ties the need for durable state to no-expiry grants.